**"Matter-specific overrides" in `matter.md`**

"Matter-specific overrides" is a heading in the `matter.md` template of the matter-workspace skill, in Anthropic's employment-legal plugin (claude-for-legal repository). It holds "any deviation from the practice-level playbook that applies to this matter and only this matter." The template gives three sample entries, on a liability (LoL) cap, tone and governing law:

```markdown
- [e.g., "LoL cap: client requires 24 months, not house standard 12."]
- [e.g., "Tone: relationship-preserving — counterparty is a strategic partner."]
- [e.g., "Governing law: must be English law, not Delaware."]
```